**Memory use of raw YUV420 frames in the Zoom Windows Meeting SDK**

The Zoom plugin's Windows raw video capture guide, in anthropics/knowledge-work-plugins, gives memory figures for raw frames in YUV420, the format in which the Meeting SDK delivers video. One frame at 720p (1280x720) takes 1.38 MB, and one at 1080p (1920x1080) takes 3.11 MB. At 30 frames per second, that works out to about 41 MB/sec for 720p and about 93 MB/sec for 1080p. For high performance, the guide recommends buffering and separate processing threads.